**`user.tool_confirmation` after a reconnect (Claude Managed Agents, Ruby)**

`user.tool_confirmation`, the event that allows or denies a paused tool call, is still required after a Ruby client reconnects to a Managed Agents (beta) session. The duty covers live events and also the history returned by `client.beta.sessions.events.list`. Any past tool call whose `evaluated_permission` is `ask`, and which shows neither a confirmation nor a result, must be answered.

```ruby
# past: a listed tool-use event with an unanswered ask; approve is your own function
client.beta.sessions.events.send_(
  session.id,
  events: [{
    type: "user.tool_confirmation",
    tool_use_id: past.id,
    result: approve(past) ? "allow" : "deny"
  }]
)
```